Marta builds an invoice tool for a small accounting firm. Her agent is supposed to hand back tidy JSON, and most days it does, but some runs finish with no usable data at all, and she wants to know where to look first.

She is using structured outputs in the Claude Agent SDK, where a JSON Schema defines the shape of the answer and the SDK checks the agent's output against it, re-prompting when they don't match. Generation fails when the agent can't produce valid JSON that fits the schema. Three causes are typical: the schema is more complex than the task supports, the task is worded ambiguously, or the agent runs out of retries while correcting validation errors. A model fallback can also cause the failure without any validation problem, so Marta should read the `errors` list on the error result before changing anything.